Each existing Priority Tier commitment on the Claude API fixes more than token throughput. Alongside its input tokens per minute and output tokens per minute, it specifies one particular model version and a duration, which is 1, 3, 6 or 12 months. Priority Tier is the legacy service tier that the API serves ahead of all other requests. Anthropic does not sell these commitments anymore; an organization that has one can continue using it through its contract end date.